**Q: How does Restream pitch its Claude plugin? What is it supposed to be?**

The Restream listing in the Claude marketplace calls the plugin "an AI-powered streaming agent that gets you live everywhere with less clicking." That phrase is the listing's own description of the product. The stated aim is to make Restream a native part of your AI workflow, meaning that streaming tasks happen directly from Claude. The tasks the listing names include scheduling, broadcasting and managing live streams across 30+ platforms, turning recordings and videos into clips, and reading viewer chat.